Anthropic's C# SDK for the Claude API ships on NuGet under the name `Anthropic`. Its latest version is `13.25.0`, it targets .NET Standard 2.0+, and it includes `IChatClient` integration. Anthropic's Go SDK is found at `github.com/anthropics/anthropic-sdk-go/v2`. Its latest version is `2.27.0`, and its design relies on context-based cancellation and functional options.